A higher writing speed does not guarantee an earlier finish on the Claude API: if the faster model produces more text, the full response can arrive later. Check for this before sending low-reasoning jobs to a smaller model, which is worthwhile as long as the output doesn't grow. If you want tokens generated more quickly after the response begins and you are using Opus 5.5, the setting to turn on is fast mode.